Given a Developer API key for the Claude API, a C# developer has two places to put it so that the Anthropic C# SDK uses it. One is the environment variable `ANTHROPIC_API_KEY`. The other is the code itself, as in `AnthropicClient client = new() { ApiKey = "my-anthropic-api-key" };`. Both routes correspond to the same client property, `ApiKey`, for which the SDK defines no default.